**Choosing a classic Zoom OAuth scope for Zoom Virtual Agent and workforce data**

The Zoom plugin for Claude, kept at `partner-built/zoom-plugin` in Anthropic's knowledge-work-plugins repository, includes a reference of classic Zoom OAuth scopes. A scope is a named permission that a Zoom app requests, and the reference pairs each one with a short description and a list of associated APIs. This guide covers Zoom Virtual Agent (ZVA) and workforce management.

**If the app changes knowledge base content,** the matching scope is `zva:write:km_kbs`, described as "View and manage your knowledge bases and articles". Four APIs are associated with it: Create sync request, Create article, Update article and Delete article.

**If the app only retrieves articles or sync information,** look at `zva:read:km_kbs`, "View your knowledge bases and articles". Get article, Get articles and Get sync appear under this scope and are absent from the write scope's list.

**If the app reports on ZVA engagements,** choose `zva_report:read`, whose description reads "View zva engagements". Five APIs belong to it:

- Get ZVA engagements
- Get ZVA transcripts
- Get ZVA query details
- Get ZVA variable details
- Get ZVA Surveys

**If the app views workforce management information,** the classic scope is `workforce_management:read:admin`. It sits in a separate category named workforce_management, while the three ZVA scopes are grouped under ZoomVirtualAgent.

Spelling matters when copying these names. The two knowledge base scopes begin with `zva:` and end with `km_kbs`, whereas the reporting scope begins with `zva_report`, joined by an underscore, and ends with `read`.